**When the Claude Messages API's computer toolset holds a key down, the length is in milliseconds, isn't it?**

It is in seconds, not milliseconds. The `hold_key` action takes a `ComputerHoldKeyInput` object with two fields. The first, `text`, is a string naming the key or key combination to hold. The second, `duration`, is a number giving how many seconds to hold it, and its maximum is 300, which is five minutes. A value such as 1000, written with milliseconds in mind, would be over that maximum. This input holds the Right key for 5 seconds:

```json
{ "text": "Right", "duration": 5 }
```